**Apart from the per-platform ones, which tools ship with Adspirer Marketing Analytics & Attribution?**

Eight further tools appear in the Claude marketplace listing for Adspirer Marketing Analytics & Attribution, in addition to those tied to individual ad platforms and Google measurement products. Three have names that match features the listing describes (conversion-tracking audits, funnel diagnosis and competitor ad research): `audit_conversion_tracking`, `diagnose_funnel` and `competitor_ads_research`. The other five begin with `get_`: `get_campaign_performance`, `get_meta_campaign_performance`, `get_connections_status`, `get_usage_status` and `get_tool_schema`. The plugin as a whole is read-only and cannot create, modify, pause or spend anything.